An issue can deserve the "ready to spec" label, which signals that a contributor can start building product and technical specs, as long as it describes a real problem, even if the exact UI or UX shape remains undefined. Warp's issue triage agent missed that label on a sample issue, and a maintainer left feedback on it. The fix came as a PR against the triage agent's inner skill file, containing the smallest edit that captured the concrete signals in maintainer comments. Its author was the scheduled improver agent that Warp calls "update triage."